# Test plan: edge cases for a client ported to the Usage and Cost Analytics API

These tests target behavior that differs between the legacy Usage and Cost API and the beta Usage and Cost Analytics API.

**Test 1: a bad filter value.** Send an API key ID that doesn't exist, then an unknown workspace ID, then a misspelled `models[]` name. Expected: each value matches nothing and no error comes back. The legacy API rejected unknown API key and workspace IDs, so the client needs its own check for typos.

**Test 2: list size and spelling.** Confirm that the client never puts more than 100 values in one filter list, and that it sends `context_windows[]` instead of the legacy `context_window[]`.

**Test 3: identity filters.** Pass the tagged IDs once sent in `account_ids[]` and `service_account_ids[]` through `actor_ids[]`; the IDs are unchanged. An actor is the identity behind a request. Replace `group_by[]=account_id` and `group_by[]=service_account_id` with `group_by[]=actor` or `actor_type`, and assert that the parser reads `actor.user_id` or `actor.service_account_id`.

**Test 4: no geo, no tier.** Feed the parser usage that has no inference geo or service tier. Expected: `inference_geo` and `service_tier` are both `null`, where the legacy values were `"not_available"` and `"standard"`. A request filtered with `inference_geos[]=not_available` should still return the rows lacking a geo.

**Test 5: the default workspace.** For a Claude Console organization, expect the default workspace's real `workspace_id`, and delete any rule that maps `null` to "default". Skip this test for a Claude Enterprise integration that uses an Analytics API key, because `workspace_id` and `api_key_id` are both `null` there.